During a review, an engineering manager named Lars asks how much access Claude gets once the team swaps the official Claude app for an app they created themselves. According to the Claude Code Action setup guide, a token generated from a custom GitHub App has exactly the permissions configured on that app and nothing more. Lars can therefore answer his question by reading the app's permission settings. There is a lower bound as well: the app must have read/write permissions for Issues, Pull Requests and Contents. When a teammate proposes making Contents read-only, Lars declines, because that would fall below what the guide requires for the custom app.